Aisha manages operations at a logistics company and is writing onboarding notes for colleagues who will use an AI assistant to recap Slack conversations. She wants to explain, step by step, which tools run when someone asks for a channel recap.

In Anthropic's GitHub repository anthropics/knowledge-work-plugins, the partner-built Slack plugin's `summarize-channel` command tells Claude to use three Slack tools, in this order:

1. `slack_search_channels` finds the channel ID for the channel name provided, after any leading `#` is removed.
2. `slack_read_channel` reads the channel's recent messages, with a default limit of 100.
3. `slack_read_thread` reads the contents of threads for any messages that have replies.

Each step builds on the previous one: the search identifies the channel, reading the channel shows which messages have threads, and reading those threads brings threaded discussions into the summary Claude then writes.